**Q: I was browsing anthropics/k12-teacher-skills on GitHub and found `references/math.md` under the check-for-understanding skill. What is that file for?**

It holds the full instruction set for the build, which is Step 4 of the skill's SKILL.md. The skill, `k12-check-for-understanding`, is one of four agent skills included with Claude for Teachers, and its job is to produce a short formative check of 1–3 items for a math standard. When Claude reaches the build step, `references/math.md` tells it how to label the standard's aspect of rigor, how to map documented student errors to features of the question stem, how to design the items, and what to write in the notes for the teacher. The file sits at `plugin/skills/k12-check-for-understanding/references/math.md` in Anthropic's repository.